**Q: Which endpoint uploads a file to Zoom Video Management?**

Use POST `/video_management/files`. The Zoom plugin for Claude, a partner-built plugin in Anthropic's knowledge-work-plugins repository, lists it in its Video Management reference with the summary "Upload file for video management" and the operation ID `uploadVODtFile`. Copy that ID exactly, including the lowercase "t" between "VOD" and "File".

```
POST https://api.zoom.us/v2/video_management/files
```

This upload is the only operation under the files tag of the Zoom Video Management API; the tag's count in the reference is 1. Because scopes are defined per operation, check the Zoom API Hub page for this call to find the exact scopes it needs before implementing it.